**Getting the rest of a truncated response from Claude Opus 5.5, Sonnet 5.5, Fable 5.1 or Haiku 5.5**

Suppose a reply from a current Claude model (Claude Opus 5.5, Claude Sonnet 5.5, Claude Fable 5.1 or Claude Haiku 5.5) stops unfinished because it reached its `max_tokens` cap. The remaining text is requested by having the user speak next, with an instruction such as "Continue exactly where you left off." Sending the partial reply as the request's last message, an assistant prefill, does not work here, since these models answer it with a 400 error. The supported route is a new user turn.